On the launch checklist for a gym chain's class-booking assistant, one line says "safeguards on," and a junior engineer has ticked it because Amazon Bedrock shows the word `enabled`. The reviewer asks where copies of members' questions and Claude's answers are being written, and nobody has created any storage.

The tick came too early. Enterprise Frontier Safeguards (EFS), in beta on Amazon Bedrock, goes live only when the organization connects an Amazon S3 bucket of its own. Bedrock may report EFS as `enabled` ahead of that connection. Until the bucket is attached, Bedrock keeps copies of prompts and responses in storage managed by AWS, and that arrangement is not EFS.

The engineer should untick the line, connect the gym chain's S3 bucket by following AWS's EFS setup guide, and make the bucket connection the item that the checklist verifies.